**From residency requirement to endpoint choice**

How tightly data residency must be bounded points to the right endpoint on Claude Models on Google Cloud (Google managed). If residency is flexible and availability matters most, choose global. If residency must stay within a broad geography but one region would not give enough availability, choose multi-region. If residency must be a single region, or strict compliance mandates apply, choose regional. Before settling on regional, check the model, since nothing newer than Claude Sonnet 4.6 is served there.